Anthropic's research page, located at https://www.anthropic.com/research, is the place Anthropic recommends for learning more about how its technology works. The page also covers the company's research on developing safer, steerable, and more reliable models. Anthropic points Claude users there when explaining why Claude occasionally hallucinates, that is, produces incorrect or misleading responses.